A team building a moderation queue or an admin panel can test whether its steps work while the screens are still unpolished. Clicking through a prototype answers that question early, before visual finish has been added. Describing the tool to Claude in a conversation produces such a clickable prototype, which is why Claude Design works well for internal tools of this kind.